**The "test on similar tasks" step for a new Agent Skill**

"Test on similar tasks" is the step in which a newly created Agent Skill is tried on related use cases. The tester is Claude B, a fresh Claude instance with the Skill loaded. The developer watches three things: whether Claude B finds the right information, whether it applies rules correctly, and whether it handles the task successfully. Any struggle or omission goes back in specific terms to Claude A, the instance that helped write the Skill. A forgotten date filter for Q4 is one such detail.